**Q: Step 4 of the clinical-trial-protocol skill writes the last sections, so I end up with the finished single-file protocol right there, correct?**

No. In the clinical-trial-protocol skill from Anthropic's anthropics/life-sciences repository, Step 4 (operations and statistics) generates the final sections of the protocol but leaves them unconcatenated. At that point the content sits in separate waypoint files: `waypoints/02_protocol_foundation.md`, `waypoints/03_protocol_intervention.md` and `waypoints/04_protocol_operations.md`. You must proceed to Step 5, which joins all the sections and creates the final concatenated protocol, `waypoints/protocol_complete.md`. The example summary shown at the end of Step 4 lists that concatenation as the first of its next steps.